**Q: `pairing` is the default DM policy in the Telegram plugin, so it must be the recommended one to keep running. Right?**

No. The `/telegram:configure` skill, in the Telegram plugin from Anthropic's claude-plugins-official repository, sets `allowlist` with a defined list of senders as the goal for every setup. It says `pairing` "is not a policy to stay on" and calls it a temporary way to capture Telegram user IDs you don't know. Under pairing, a person DMs the bot, gets a code, and you approve it. Once the IDs are in, pairing has done its job and should be turned off.

The skill is firm with Claude on this point. Its instructions read: "Never frame `pairing` as the correct long-term choice. Don't skip the lockdown offer."